Going live before code freeze, in time to capture this year's holiday traffic, is a goal that Anthropic says companies can reach in weeks. The route it describes begins with forking the commerce agent repository and making three choices: which type of agent, which industry, and which way to build. Anthropic makes this claim under the heading "Holiday revenue this year, not next" on its Claude for commerce page.